Performance and a fully featured developer experience were the two grounds on which GitLab, the DevSecOps platform company, picked the models behind its AI-powered Duo features. The models it selected were Claude 3 models from Anthropic. Anthropic's customer story about GitLab records this decision and describes Claude as powering key GitLab Duo features.